**Recovery when a gateway changes only the status code to `422`**

From Claude Desktop 18.19841.1 onward, a Claude Desktop on 3P session can still recover invisibly after an LLM gateway alters the provider's rejection of thinking blocks on a model with preserved thinking. It drops the thinking blocks from earlier turns, sends the request again, and shows the user just the answer. The altered response that gets this treatment is one where the gateway left the provider's message in place and set the status to `422`.